**I submitted an MCP connector to the Claude directory. I assume it has to go through every review stage in order. Where do I track which one it's at?**

Open the connector from the list of submissions in the developer portal at claude.ai/directory/manage. A card at the top of the connector's page shows the status, one sentence about it, and the next step when there is one.

An MCP connector submission can show six statuses: **Draft**, **In review**, **Changes requested**, **Not approved**, **Approved** and **Published**. They aren't a fixed sequence, though. A submission doesn't pass through every one, so skipping some of them is normal. Plugin bundles use a different set of statuses.